**Q: For debugging, I want to print which tool Claude picked, the arguments and some call identifier. Python SDK. Attributes?**

Use `name`, `input` and `id` on the `tool_use` block, which sits in `response.content` after a `client.messages.create` call in the Anthropic Python SDK:

```python
import json

tool_use = next(block for block in response.content if block.type == "tool_use")
print(f"Claude called {tool_use.name} with {json.dumps(tool_use.input)}")
print(tool_use.id)
```

In a sample run, `claude-opus-5-6` had a `get_weather` tool with a required `location` string and was asked "What's the weather in San Francisco?" The first print statement produced:

```text
Claude called get_weather with {"location": "San Francisco, CA"}
```

Keep `tool_use.id` around, since the `tool_result` you send back refers to it in its `tool_use_id` field.